A Slack message that has been deleted can still exist in Anthropic's records if Claude had already read it during a conversation. That is because Anthropic keeps a transcript per conversation, covering whatever Claude read as it worked, and deleting in Slack doesn't edit a transcript that includes the message. Those transcripts are one of two things stored for Claude Tag, Anthropic's Claude app for Slack channels; the second is the per-channel memory notes that Claude maintains.